**Conditional fields in `stop_details` on a Claude API refusal**

`fallback_credit_token`, `fallback_has_prefill_claim`, and `recommended_model` are fields of `stop_details` that a Claude API refusal (`stop_reason: "refusal"`) doesn't always include.

| Field | Present when |
| --- | --- |
| `fallback_credit_token` | One of the fallback credit betas is in use |
| `fallback_has_prefill_claim` | One of the fallback credit betas is in use |
| `recommended_model` | The request set `fallbacks` |

`recommended_model` belongs to the beta Messages API's refusal details. Treat it as a hint, because the request might not be valid for the model that it names.